A custom-furniture workshop wants short scripts that turn cabinet dimensions into cut lists. Its developer was about to add "please don't browse the internet" to the assistant's instructions, since the arithmetic needs nothing online.

Claude Managed Agents (beta) handles this in the agent's tool settings, and the guidance is to give an agent only the tools it needs. The quickstart agent, whose task is writing a short Python script, keeps the prebuilt toolset `agent_toolset_20260401` for bash and file operations and sets `enabled` to `False` for both `web_search` and `web_fetch`. The cut-list agent can copy that in the Python SDK:

```python
from anthropic import Anthropic

client = Anthropic()

agent = client.beta.agents.create(
    name="Cut List Writer",
    model="claude-opus-5-6",
    system="You write short Python scripts that compute cut lists.",
    tools=[
        {
            "type": "agent_toolset_20260401",
            "configs": [
                {"name": "web_search", "enabled": False},
                {"name": "web_fetch", "enabled": False},
            ],
        },
    ],
)
```

Search and fetch are separate tools, so each has its own object in `configs`.